**What makes a computer use failure auditable?**

Spotting odd agent behavior, reconstructing an incident afterward and steadily hardening a system all depend on having a record of what the agent did. That record should cover every action in order, with the screenshot from each step. Anthropic recommends this logging for any computer use deployment, and lists it among the practices that apply regardless of classifier use in "Best practices for computer and browser use with Claude," dated May 13, 2026.